**Q: Does `max_items = 0` on `anthropic_beta_memory_stores` return an empty list?**

It does not. In the Anthropic Terraform provider (public beta), `max_items` is an optional Number argument of the `anthropic_beta_memory_stores` data source, and it sets the maximum number of items to fetch. A value of 0 behaves the same as leaving the argument unset: all items are fetched. To cap the number of memory stores that the data source fetches, give the limit you want:

```hcl
data "anthropic_beta_memory_stores" "first_ten" {
  max_items = 10
}
```

This configuration fetches at most 10 stores, which appear in the read-only `items` list.